There is a window of risk during manual token rotation for MCP tunnels on Claude Platform (research preview). It closes when every Docker Compose host has the new `TUNNEL_TOKEN` and has run `docker compose up -d cloudflared`. Inside that window, a crash or host reboot that restarts cloudflared leaves the host unable to reconnect, so update each machine promptly. The window opens the moment you click **Rotate token** on the tunnel detail page in the Claude Console, which invalidates the current token at once.